# Error clinic: 400 responses and out-of-order results with async tools

Three symptoms in Claude Managed Agents sessions with async tools (beta, header `managed-agents-2026-04-01`) come from timing.

## `user.define_outcome` returns 400

Check the session's status. The event gets a 400 error at `requires_action`. While the session is `running`, the event waits until the turn ends instead. An outcome evaluation also waits for the end of the turn, so a delay before an evaluation starts is expected.

## A tool result for a workflow run's call returns 400

The server has probably closed the call and archived the thread. A workflow run's thread follows the rules for subagent threads and adds two more. A stop other than the budget fails the thread, ends its scripts, and closes its open calls, including those waiting on your client. Success has a similar effect: when the server accepts the thread's result, it ends the thread's scripts and closes their calls. After archival, a late result for such a call can return 400.

## An error result shows up before the call it belongs to

This happens on the primary thread's stream. When a subagent makes a call that waits on you, the call reaches the primary stream right away. Results that the server writes for the call go to the subagent's stream. For a call that the server closes or that you deny, the primary stream also receives a copy of the error result, and the copy can arrive ahead of the call's event.

Record the results that you see, and skip any call that already has one. Don't rely on the copy as your only signal either, because a call might get no copy when the subagent's thread is archived.